**Seeding a Claude managed agent with pre-fetched documents**

*I'd like to hand my agent a few knowledge-base snippets at the very start. Can I drop them into the opening user message as search result blocks, like any other Claude request?*

Not in Managed Agents. A `user.message` event doesn't accept `search_result` blocks, the content type that holds retrieved text with a source and title. The only place Managed Agents takes them is a tool result, for example a `user.custom_tool_result` event, so your snippets need to come back as the output of a tool. The pattern you have in mind belongs to the Messages API, which permits these blocks both in tool results and directly in user messages. In Managed Agents, each block also needs `citations` with `enabled` set to `true`.